Your app knows a customer as a user profile, while the customer has a Claude organization of their own. Claude Platform Linked billing (beta) joins the two with a record called a connection. When you link the customer, the code exchange hands back that record's connection ID alongside the OAuth tokens for the customer.